Code that attaches a customer's bucket to an already linked workspace for Enterprise Frontier Safeguards (EFS) sets two Claude Admin API fields to that one bucket, and their spelling depends on the SDK language. The API's own names are `safeguards_storage` and `transcripts_storage`. The equivalents are:

| SDK | Safeguards field | Transcripts field |
|---|---|---|
| C# | `SafeguardsStorage` | `TranscriptsStorage` |
| Go | `SafeguardsStorage` | `TranscriptsStorage` |
| Java | `safeguardsStorage` | `transcriptsStorage` |
| PHP | `safeguardsStorage` | `transcriptsStorage` |